**Getting a Mantle model into the `/model` picker**

To make a model from Mantle (the Amazon Bedrock endpoint with the native Anthropic API shape) show up in Claude Code's `/model` picker, add its ID to the settings file under `availableModels`. Be aware of the side effect: the picker becomes limited to what the list contains. Claude Code adds any entry beginning with `anthropic.` as a custom option, and sends it to Mantle if the ID matches the Mantle format.

```json
{
  "availableModels": ["opus", "sonnet", "claude-haiku-4-5", "anthropic.claude-haiku-4-5"]
}
```